To add automated code review to a deployment pipeline that runs in a headless environment like GitHub Actions, a user can authenticate with API keys. Someone signing in interactively can use OAuth instead. Both options belong to the authentication management and CI/CD integration included in Optibot Code Review, a Claude Code plugin listed in the Claude marketplace.